# Which permission mode a scheduled task starts in (Claude Desktop on 3P)

A scheduled task in Claude Desktop on third-party (3P) is a saved prompt that the app runs in a new session at the times a user sets. Each task in the Claude tab has a permission mode, and both the app version and the administrator's configuration decide which mode a new task gets.

From Claude Desktop 19.56994.0 onward, the deciding key is `autoModeEnabled`. With the value `true`, a new task begins in **Auto**, and it makes no difference whether the user built it on the **Scheduled** page or Claude created it. One case differs: a task that Claude creates in a project chat's thread begins in **Manual**. With the value `false`, or with the key unset, new tasks begin in **Manual**.

In releases earlier than 19.56994.0, every new scheduled task in the Claude tab begins in **Manual**. Updating the app leaves the mode of existing tasks as it was. The mode that a user last picked for a session has no influence on a new task.

The starting mode can be changed. Where `autoModeEnabled` is `true`, the **Permissions** setting offers **Auto** and **Manual** when the user creates or edits the task. **Auto** works only with a model that supports it.

A third choice exists in Claude Desktop 20.3155.0 or later. If the administrator sets `skipApprovalsEnabled` to `true`, **Permissions** also offers **Skip all approvals**. A task with that choice acts without most approvals on its scheduled runs, and it does so even when nobody is at the device.